# Decision Guide: Tool Search, Context Editing or Programmatic Tool Calling?

The Claude API has three features for making an AI agent's requests smaller. One targets tool definitions (the descriptions of what each tool does), one targets results that have stopped being useful, and one targets results that Claude never had to see. Answer these questions about your agent.

**Does it have 10 or more tools, most of which aren't needed in every request?**
Choose tool search. A tool's definition stays out of what Claude reads until Claude looks it up. The lookup must happen before the tool can be used, so fewer tokens come at a small cost in speed. Don't put `defer_loading`, the setting that marks a tool for lookup, on tools that appear in almost every request; the tool search documentation suggests that your 3 to 5 most-used tools remain loaded.

**Does it run long tasks in which old tool results stop mattering?**
Choose context editing, which is in beta. A typical case is an agent that reads logs one after another. Without the feature, the request for log number 20 still includes the whole text of 19 logs that Claude no longer needs.

**Does it call tools many times, and could a simple rule pick the results worth keeping?**
Choose programmatic tool calling. Claude writes code, the code calls your tools, and only the code's final result reaches Claude.

As a test case, take an agent that answers questions about a codebase with 70 tools, of which Claude uses 2 or 3 per question. It matches the first question, so tool search is the feature to add first.